For work on invoices and estimates, Claude can be connected to a server whose listed tools include `convert_estimate_to_invoice`, `add_line_item`, `add_to_invoice`, `create_deposit_invoice` and `create_draft_invoice`. These five names appear among the tools of BillingMart's MCP server, the Claude marketplace plugin that links Claude to a user's BillingMart workspace for managing billing through natural language.